**Q: I assume the idea in the bio-research plugin's Decision Tree Navigation skill is to keep strategy in mind while I run experiments, doing both at once. Correct?**

No. Decision Tree Navigation, part of Anthropic's bio-research plugin, says the two modes cannot be done simultaneously. Its core principle is "Learn the altitude dance," which means moving back and forth frequently between two levels. Level 1 is full immersion in experimental details or coding. Level 2 is stepping back, clearing your head and evaluating the results as if someone else did the work. Because you can only occupy one level at a time, the skill treats deliberate alternation between them as the key to navigating a project's decision tree.